**`server_unrecognized_result` on a `no_verdict` line**

`server_unrecognized_result` in the Claude Desktop diagnostic report means that the session can't read the `safeguard_results` field, in which the model provider returns its Auto mode verdicts through an LLM gateway. Actions that need a review don't run. If Claude Code's built-in safety check hasn't ended (it ends on February 16, 2027), turn off **Server-side Auto mode checks** for now. Then compare what your gateway returned to the client with the pass-through requirements, which call for `safeguard_results` to be passed along unchanged.